**Q: When is it worth giving each hook event its own file instead of one big hooks.json?**

The plugin-structure skill in Anthropic's plugin-dev plugin calls that layout event-based organization and lists three situations for it in a Claude Code plugin: having 10+ hooks, having different teams manage different events, and having complex hook configurations. If one team looks after PreToolUse hooks and another looks after Stop hooks, for instance, they can work in `pre-tool-use.json` and `stop.json` respectively. A build script is needed to combine the per-event files into `hooks.json`, since Claude Code has no support for file references. For 5-10 hooks with simple logic, the skill suggests a single `hooks.json` instead.